**Pre-launch checklist: cited field extraction on the Claude Messages API**

Use this list before shipping a service that pulls named values from documents and attaches a citation (a pointer to the supporting passage) to each value.

**Request construction**

- [ ] No code path sends `output_config.format`, or the deprecated `output_format`, in a request where citations are on. With citations enabled on any `document` or `search_result` block, either structured outputs parameter makes the API answer with a 400 error.
- [ ] The output layout comes from the prompt, which asks for one "field: value" line per field for our own code to parse.
- [ ] Neither the system prompt nor the user prompt demands JSON only. An instruction like "Return only a JSON object, no other text" raises no error, yet the reply might carry few or no citations, so a status code check would miss the problem.

**Caching**

- [ ] A document reused across requests has `"cache_control": {"type": "ephemeral"}` on its top-level `document` block, beside `"citations": {"enabled": True}` (Python syntax). Later requests with the same document then benefit from the cached content.
- [ ] Nobody relies on caching the citation blocks of a response. Those cannot be cached directly, and only the documents they refer to can be.

**Handling the reassembled lines**

- [ ] A line with no colon is skipped.
- [ ] Other lines are split at the first colon, and spaces are trimmed from both name and value.
- [ ] A name outside the requested set, for example a closing note, is discarded.
- [ ] Every requested field is tested for a value and for at least one citation. The API guarantees neither, so the service needs defined behavior for a field that fails.